Two participants in a trial went into hospital the same week: one for an overnight stay the protocol had scheduled, the other unexpectedly with a new illness. A study nurse needs to know which admission must be treated as the grave kind.

The clinical-trial-protocol skill in Anthropic's healthcare plugin (anthropics/healthcare) defines a serious adverse event (SAE) per 21 CFR 312.32 for drugs or 21 CFR 812.3(s) for devices. Any one of six criteria is enough:

1. Death
2. Life-threatening
3. Hospitalization, new or prolonged
4. Persistent or significant disability
5. Congenital anomaly or birth defect
6. Important medical event requiring intervention

Planned protocol hospitalizations, elective procedures and social admissions are excluded. The scheduled stay is therefore not an SAE, while the unplanned admission meets the hospitalization criterion.